A developer on call for an insurance-quote comparison site needs a runbook entry for `model_request_failed_error`, which has just appeared on an agent session's event stream.

The session belongs to Claude Managed Agents (beta, header `managed-agents-2026-04-01`) and was created with async tools, using the `async_tools` field. The error type is shared with other failed model requests, so it doesn't identify the cause alone. With async tools, one cause to check is that the Messages API refuses async tools, either for the thread's model or for the organization.

The recovery has two steps:

1. Interrupt the agent, which ends its open scripts.
2. Create a new session. Create it without async tools, by omitting `async_tools` or setting it to `{"type": "disabled"}`. If the model is the cause, a new session with a model that supports async tools also works.

The runbook should also list a disallowed inference geography as a possible cause.